A platform engineer, Wei, knows in advance that his agent's Docker commands should run outside the sandbox. He is unsure whether to let the model ask each time or to settle the matter in configuration.

The TypeScript Agent SDK's `sandbox` option has a separate setting for each approach. Entries in `excludedCommands` take a call out of the sandbox with no model involvement. `allowUnsandboxedCommands` works differently: it lets the model request unsandboxed execution by setting `dangerouslyDisableSandbox: true` in the tool input, and Claude Code evaluates permissions for each such request.

Since Wei has already decided about Docker, `excludedCommands` fits:

```typescript
sandbox: {
  enabled: true,
  excludedCommands: ["docker *"],
  allowUnsandboxedCommands: false
}
```

`excludedCommands` defaults to `[]` and `allowUnsandboxedCommands` defaults to `true`. Wei sets the latter to `false` because he doesn't want the model asking to move other commands out.